Eval runners for Claude-powered apps are usually plain Python scripts. A runner is the component that takes each input example and runs the application against it so that the output can be graded. Python is only the common case, and `/claude-api build-eval`, the eval-building command in the `claude-api` skill, does not require it: a CLI, a pytest suite or any other form that fits the project's stack is equally acceptable.